**Stress-testing a narrative with Claude Cowork**

Claude Cowork has read all the material behind a deck it built, so it knows where the weak points are and can stress-test the story. A follow-up prompt asks it to play devil's advocate, name the three toughest questions the board could ask about the quarter, and say where the narrative is weakest. The same prompt has Claude update the speaker notes with how to handle each question, citing specific data points from the appendix.